Setting `created_at.lt` decides where a polling window ends when you read the Activity Feed of Anthropic's Compliance API by time range (window polling). Keep that timestamp at least 1 minute behind the current time. Activities become queryable within 1 minute of occurring, and that figure is the documented indexing lag, not a soft recommendation. If the bound sits nearer the present, activities that index late are dropped silently and permanently, because later windows begin past them. Security posture activities are an exception to the timing: they can take longer than 1 minute to become queryable.